**A gateway that has to rewrite Claude Code's system content**

Some gateways can't forward system content untouched. Such a gateway shouldn't remove or relocate Claude Code's attribution block (client name, version, conversation fingerprint), since Claude endpoints at Anthropic and at the cloud providers read it for attribution. Have the Claude Code CLI leave it out by setting `CLAUDE_CODE_ATTRIBUTION_HEADER=0`, though certain auto mode classifier requests to `api.anthropic.com` retain it. This switch serves compatibility with gateways and third-party caching and offers no privacy control, because a direct connection sends the whole request to the Anthropic API regardless.